**Order, payment and refund tools in the Cashfree connector**

The Cashfree connector for Claude lists eight tools for orders, payments and refunds on its Claude marketplace page:

```
create_order
get_order
get_order_extended
get_payment_by_id
get_payments_for_an_order
get_payment_modes
create_refund
get_refund
```

Three of the names refer first to orders, three to payments and two to refunds. Two of them begin with `create` and the other six begin with `get`.